Before writing any automation, the sole developer of a knitting-pattern generator lists three chores for the Claude Console organization: set human review on a workspace, change an OpenTelemetry destination, and send a `data_controls` request. One chore runs in a utility that accepts only an API key.

All three are sensitive actions in the Admin API, and an access token is the first choice. It needs the `org:admin` scope, except for the user profile `data_controls` request, which needs `user:developer` or `workspace:developer`. The same choice applies to setting a workspace's External Storage.

For the key-only utility, the fallback is a personal key or service account key that's scoped to the organization, with **Allow API keys to perform sensitive actions** turned on by an admin. A Console Admin API key can't do these chores even then. While the setting is on, someone who finds a leaked key can perform sensitive actions too.